**`x-should-retry: true` on installation-setting writes**

`x-should-retry: true` can accompany a `503` from the Claude Enterprise Plugins API when several installation-setting writes for the same plugin arrive at the same time. An installation setting controls who can use an organization-owned plugin. Requests answered this way are safe to send again after a second or two. Send installation-setting writes for one plugin one at a time, a rule that is separate from the API's rate limits.